**Q: How do we stop Claude Code on a developer's laptop from reading files it has no business reading?**

Managed settings offer two levels for local sessions, according to Anthropic's enterprise guide to securing coding agents (November 23, 2026).

At the baseline level, a starting point that developers can add to, admins write Read deny rules for sensitive paths in `permissions.deny`. A deny rule defined in managed settings can't be overridden by any user or project setting.

At the locked level, which can't be changed by developers, admins restrict file-tool reads to the project and block listed paths. The two settings for this are `permissions.blockReadsOutsideWorkingDirectories` and `sandbox.filesystem.denyRead`.